**Getting recording permission for a Zoom Linux app**

Three routes give a Zoom Meeting SDK app on Linux the recording permission it is missing. The app can wait until the host grants it. It can instead join as host by means of `onBehalfOf_Token`. It can also carry a token from Zoom's Recording Token API in the `recording_token` config field, shown blank below. The Zoom plugin's reference offers these as fixes for the failure it titles "Cannot Start Raw Recording".

```
recording_token: ""
```